A controller at a software reseller is tired of commentary that states reasons nobody confirmed and figures nobody can trace. He wants a fixed routine for Claude that any analyst can trigger. Claude's finance tutorial gives an example skill, a written procedure Claude follows for one task, called /variance-commentary. It has four steps:

```
1. Ask which cost center, month, and export to use.
2. Explain every variance over 10% or $10,000, and cite the export row for each figure.
3. Mark open items "To confirm," and list assumptions at the end.
4. Do not send or post anything.
```

The row citations let him trace each number back to the export. The "To confirm" label and the closing list of assumptions show him where context is missing, and the last step keeps the output a draft for review.